**Q: Checking something while I name types in my client code: the Claude API has both a singular and a plural "warning" object for plugin marketplace validation, correct? I assumed one was a typo at first.**

Correct, they are two distinct types. The Claude API's Plugin Marketplaces reference defines three object types for marketplace validation:

- `PluginMarketplaceValidationPluginErrorObject`
- `PluginMarketplaceValidationPluginWarning`
- `PluginMarketplaceValidationPluginWarnings`

One is named for errors and two for warnings, and the warning names differ only by the final "s". Marketplace validation in the Claude API means checking whether a plugin marketplace would synchronize into claude.ai without connecting or storing it, which `POST /v1/organizations/plugin_marketplaces/validate_repository` does for a public GitHub repository and `POST /v1/organizations/plugin_marketplaces/validate_archive` does for an uploaded `.zip`.